A market research startup runs its report writer on Claude Managed Agents. The team saw short "what I'm working on" lines in a colleague's Messages API chat prototype, and an engineer has spent an afternoon looking for the agent setting that turns them on.

No such setting exists. Those lines are thinking titles, a beta feature that streams brief status text while Claude thinks, and they are available only on the Messages API. There they are switched on by streaming the request, setting `thinking.display` to `"titles"`, and sending the `thinking-display-titles-2026-12-01` beta header. An agent in Managed Agents has no `thinking` field, so there is no display setting in which to put `"titles"`.

For the report writer, the way to follow an agent's progress is session events. The chat prototype can keep using titles, since it calls the Messages API.